**The same setup, wanted in six channels**

A game studio has six squad channels in Slack, and each needs the assistant to have the same issue tracker, the same two repositories, and the same working notes. Olek, the IT administrator, keeps a checklist so that he can repeat the setup channel by channel.

Claude Tag, Claude's presence in Slack on Team and Enterprise plans, has bundles for this. A bundle is a named set of connectors, repositories, domains, plugins, and instructions that an admin adds to more than one place, so Olek's checklist becomes one named item.

He manages bundles at `claude.ai/admin-settings/claude-tag`, on the **Bundles** tab under **Claude's access**. To give a squad channel the bundle, he opens that channel's page from the **Channels** tab, clicks **Add** under **Claude's access**, and picks **Bundle**.